The Sales / Business Development tear sheet is one of the audience types offered by the tear-sheet skill in the partner-built S&P Global plugin. Its reference file is `plugins/partner-built/spglobal/skills/tear-sheet/references/sales-bd.md` in the GitHub repository anthropics/financial-services. A tear sheet here is a short company briefing, and this version prepares a sales or business development (BD) team for a client meeting. It concentrates on the prospect's business, on what the prospect's leadership is publicly prioritizing, and on angles that connect the seller's product or service to the prospect's needs.